`output_config.effort` gets a recommended starting point during `/claude-api migrate`, the `claude-api` Agent Skill subcommand that moves code to a newer Claude model. This step is called effort calibration, and the recommendation depends on the target model. For Claude Opus 5, an example is the default value, `high`. For Claude Opus 4.8 and Claude Opus 4.7, an example is `xhigh` in coding and agentic use cases.